**Anthropic Java SDK 2.56.0**

Version 2.56.0 of the Anthropic Java SDK was released on 2026-08-19. It reflected the Files API and the Skills API becoming generally available (GA), and it added two toolsets, one for computer use and one for browser use. The SDK's beta Files and Skills services adopted the GA shapes later, in version 2.59.0 (2026-08-27).